# Questions and answers: reading Claude Code plugin messages

**A tool call was blocked. How do I know which plugin did it?**
A hook blocks the action it ran for, such as a tool call or prompt, by exiting with code 2. If the hook belongs to a plugin and its stderr is the blocking message, the error's final sentence is `This hook comes from the <plugin> plugin.` Disable or fix the plugin named there. Claude Code versions before v2.1.281 left the plugin's name out.

**Are `Plugin directory does not exist: <path>` and `Plugin directory not found at path: <path>` the same error?**
No. The first is a hook failure, raised when the directory your session loaded the hooks from is gone. The second is about a marketplace entry.

**I ran `/reload-plugins` for the missing directory. What does the output mean?**
There are three outcomes:

* `Reloaded:` without an errors line: the hooks no longer refer to the missing directory.
* `N errors during load. Run /plugin for details.`: go to the **Errors** tab in `/plugin` and deal with the message it shows.
* A line ending in `Run /reload-plugins --force to apply.`: no reload took place and the hooks continue to fail, so run `/reload-plugins --force` at the Claude Code prompt.

**What do I do about `Bundled MCP server "<name>" was not started: it needs configuration`?**
The server lacks a required setting, or a saved value failed validation. For a plugin installed from a marketplace, open `/plugin`, pick the plugin on the **Installed** tab and choose **Configure** to provide the values. Once you save, the `/plugin` panel closes and Claude Code reloads plugins. The server starts when that reload applies.